What a `wag` credential specifies is the MCP server to call. It says nothing about which agent is calling. In workload authorization grants (WAG), a Claude Managed Agents beta available by request on the Claude API, several agents may share the vault holding that credential without sharing an identity. The grant, the short-lived JWT that Anthropic signs, carries the calling agent's own agent ID, and every agent receives a separate access token.